Four platforms can be used for protected health information (PHI) with Claude, each with a condition. For `api.anthropic.com`, the first-party Claude API, the feature must be eligible in Anthropic's feature eligibility table. With Claude Platform on AWS or Claude Models on Google Cloud (Anthropic managed), it must be both eligible and supported by that platform. Claude in Microsoft Foundry qualifies once its Foundry-specific requirements are met. The arrangement spanning all four is HIPAA readiness.